An aquarium shop wants its advice agent to remember each customer's tank size and fish between visits. The developer is ready to create the place for these notes and hesitates over what text to supply.

On Claude Managed Agents this place is a memory store (public beta), a workspace-scoped collection of small text documents that outlasts sessions. The Python SDK creates one from a `name` and a `description`:

```python
store = client.beta.memory_stores.create(
    name="Customer Tanks",
    description="Per-customer tank size, water type and current fish.",
)
print(store.id)  # memstore_01Hx...
```

The returned `id` starts with `memstore_` and is what later sessions use to attach the store. The `description` deserves care because the agent receives it and learns from it what the store contains. Its reader is the model. A line such as "created for the spring launch" informs colleagues and tells the agent nothing about tanks.